A grant-writing assistant sends funding guidelines to Claude as PDFs. The developer needs to show Claude's answer on screen and also log how much each document consumed, and is looking for where both appear in the reply.

The response to a Claude Messages API request containing a PDF carries both. Claude's analysis arrives as text blocks in `content`, and token consumption is reported in `usage`, split into `input_tokens` and `output_tokens`. A sample response from `claude-opus-5-6` looks like this:

```json
{
  "id": "msg_01Hfp8YuFjQ55VgWbpdHDehB",
  "type": "message",
  "role": "assistant",
  "model": "claude-opus-5-6",
  "content": [
    {
      "type": "text",
      "text": "This document is an addendum to the Claude 3 model card, reporting updated evaluation results. The key findings include..."
    }
  ],
  "stop_reason": "end_turn",
  "usage": {
    "input_tokens": 45000,
    "output_tokens": 300
  }
}
```

The app displays the `text` field of each text block and records the two numbers from `usage`.